**All our configuration lives in environment variables. Do the Java and Rust SDKs have a way to build a Claude Platform on AWS client from those?**

Both have a from-environment helper. In Java, add the artifact `com.anthropic:anthropic-java-aws` beside `anthropic-java`, keeping the two at the same version, and pass the AWS backend to the client builder:

```java
import com.anthropic.aws.backends.AwsBackend;

var client = AnthropicOkHttpClient.builder().backend(AwsBackend.fromEnv()).build();
```

In Rust, enable the crate's `aws` feature with `cargo add anthropic --features aws`, then call:

```rust
let client = anthropic::platforms::aws::Client::from_env()?;
```

The environment must hold `AWS_REGION` and `ANTHROPIC_AWS_WORKSPACE_ID`, since Claude Platform on AWS requires a region and a workspace ID and has no default for either.